**How granular is the stream when Claude writes JSON to my schema? Characters, tokens, whole fields?**

For JSON outputs (`output_config.format`) on the Claude API, the unit is one key and its value at a time. Long strings are finer grained: once the first 200 bytes have arrived, the rest of a long string value usually comes word by word. Piece sizes might change, so avoid hard-coding them.

Exceptions exist. A list of strings or numbers can arrive all at once, and so can a string with `enum`, `const`, `format`, or `pattern`. On Amazon Bedrock or Claude Models on Google Cloud (Google managed), any long string can come in one piece. Check the stop reason in `message_delta` before using the result.